# How to move a computer use agent to Claude Sonnet 5.6

Claude Sonnet 5.6 offers computer use in one form only, the `computer_toolset_20260801` toolset. A Messages API request that declares any earlier version of the computer use tool receives a 400 error. Teams coming from Claude Sonnet 5.5 or Claude Haiku 5.5 meet this change on Amazon Bedrock, where those two models accept `computer_20251124`.

Work through these steps:

1. **Swap the tool definition.** Declare `computer_toolset_20260801` in place of the older tool, and delete the beta header that the older tool required.
2. **Revise the request and the agent loop.** The agent loop is your code that runs the actions Claude asks for and returns their results. With the toolset, Claude Sonnet 5.6 can send several actions in a single turn, so a loop that expects exactly one action has to change.
3. **Delete the streaming header.** Sending `fine-grained-tool-streaming-2025-05-14` alongside the toolset produces a 400 error. The replacement is configured per tool: add `eager_input_streaming: true` to each user-defined tool that needs it.
4. **Check the other tools if you started from Claude Sonnet 4.** The text editor tool works on Claude Sonnet 5.6 only as `text_editor_20250728`. Give it the name `str_replace_based_edit_tool`, and delete whatever code handles the `undo_edit` command. An agent that uses code execution should also upgrade to `code_execution_20260521`.

When you add `strict: true` to your own tools in the same request, leave it off the computer use toolset, which doesn't accept that setting.